Lena's hobby server for a home weather station has no way to push messages when its tools change, and she worries that clients therefore cannot keep its answers. Her coworker's larger server does push such messages, and he asks whether a lifetime value adds anything for him.

Both setups are allowed by the Model Context Protocol (MCP) specification, version 2026-07-28. A server may provide `ttlMs`, the freshness hint in milliseconds, without advertising `listChanged: true` in its capabilities. Clients of Lena's server then rely entirely on TTL-based freshness. A server may also advertise `listChanged: true` and provide `ttlMs` together. Clients of her coworker's server use the TTL to avoid unnecessary refetches between notifications, while each notification acts as an immediate invalidation signal. The TTL and server-push notifications complement each other.